`MCPClient` is the central class of the Python chatbot client in the Model Context Protocol (MCP) client tutorial, which needs Python MCP SDK 2.4.0 or higher. An instance holds three things: the connection to the MCP server, the list of tools that the server offers, and the conversation with Claude. The class does not build its Anthropic client up front. It waits until that client is first needed, which means that connecting to an MCP server works even when no Anthropic API key has been set.